**Porting guide: taking memory stores from the Claude API to Amazon Bedrock**

Memory stores let a Claude Managed Agents agent keep text documents between sessions. They are offered in beta on the Claude API, Amazon Bedrock, Claude Platform on AWS, and Claude Models on Google Cloud (Anthropic managed); the last two exclude sessions on self-hosted environments. Bedrock differs from the Claude API in ways that affect a port.

**Beta headers.** On the Claude API the value depends on the endpoint. Calls that operate on memory stores send `agent-memory-2026-07-22`. Session endpoints send `managed-agents-2026-04-01`, and attaching a store to a session counts as a session call. On Bedrock, memory store requests use `managed-agents-2026-04-01` as well, so remove `agent-memory-2026-07-22` from the ported code entirely.

| Request | Claude API | Amazon Bedrock |
|---|---|---|
| Memory store call | `agent-memory-2026-07-22` | `managed-agents-2026-04-01` |
| Session call, including attaching a store | `managed-agents-2026-04-01` | `managed-agents-2026-04-01` |

**How the agent reaches the store.** A Claude API session mounts the attached store as a sandbox directory. The agent reads and writes there with the file tools it uses elsewhere in the filesystem, which is why the agent toolset has to be enabled when the agent is created. (A self-hosted sandbox gets a synced copy rather than a live mount.) Bedrock mounts no such directory. The agent goes through memory tools run by the service, so review any prompt text that tells the agent to open a memory directory.

**Setup.** Follow AWS's documentation to configure memory stores on Bedrock.

Claude Platform on AWS is a separate platform from Amazon Bedrock, and the Bedrock header exception doesn't apply to it.